**Manifest identity: `<Id>` and `<Version>` in the Claude Office add-in**

An Office add-in is deployed by uploading a manifest, an XML file, to Microsoft 365 Admin Center. According to the manifest command of Anthropic's claude-for-msft-365-install plugin, Admin Center caches a manifest by two elements taken together, `<Id>` and `<Version>`. Uploading again with an unchanged version produces no error; the upload is silently ignored.

That cache explains a question built into `/claude-for-msft-365-install:manifest`. After the build script has written `manifest.xml`, Claude is told to ask the admin whether the file replaces a deployment that already exists. When the answer is yes, the fourth segment of `<Version>` has to be raised beyond whatever value was last deployed. When the add-in is going out for the first time, the template's version needs no change.

Two upload problems trace back to these elements, and each has its own remedy.

The first is quiet. Admin Center accepts a re-upload, yet nothing changes, because Microsoft 365 caches by ID and version. The remedy is a higher fourth segment in `<Version>`, for example moving from `1.0.0.9` to `1.0.0.10`, followed by re-validation.

The second announces itself with the message "An add-in with this ID already exists". Its cause is the template that the script fetches, which carries the ID of the marketplace install. Here the element to change is `<Id>`: the text inside it is replaced with a fresh UUID, a newly generated unique identifier. Both fixes are made by editing `manifest.xml` by hand.